Priya leads a web team and wants three outcomes on pull requests: Claude signs off on documentation edits, stays neutral on application code, and stops changes to a frozen folder. Claude Approvals handles this through the `verdict` map of each rule in `.claude/approvals.yml`, which sets what Claude does and who has to approve.

```yaml
# under rules
  - purpose: "Claude may approve docs."
    paths: ["docs/**"]
    verdict: { claude: approves, seats: 1 }
  - purpose: "App code takes two people."
    paths: ["src/**"]
    verdict: { claude: comments, seats: 2 }
  - purpose: "Legacy code is frozen."
    paths: ["legacy/**"]
    verdict: { claude: blocks }
```

With `approves`, Claude can post an approving review once the **Claude Approvals** check passes, but only if every rule that applies says `approves` and every changed file is covered. With `comments`, Claude withholds its approval. With `blocks`, the check fails, and the `seats` key is omitted. A pull request that touches both `docs/` and `src/` gets no approval from Claude.